A consultant is sketching an automation for two clients, both of which want scripts to set up Claude's access in their Slack channels. Before quoting the work, he needs to know whether each client can use the programmatic route at all.

The route he has in mind is the Claude Tag API, which lets an organization's systems create bundles, add credentials and domain rules to them, and attach them to Slack channels. Two conditions apply. The API is available to organizations on a Claude Enterprise plan, so he should confirm each client's plan first. It is also in beta, and its requests carry the header `anthropic-beta: experimental-claude-tag-2026-10-21`. For the client on Claude Enterprise, he can go ahead and note the beta status in his proposal.